Among the changes refused by Claude Tag read-only mode, a few have no matching endpoint in the Claude Tag API, the beta available to Claude Enterprise organizations only. Disconnecting a Slack workspace is one example: claude.ai refuses it while the mode is on, and no API call can perform it. To make that change, an organization owner must first turn read-only mode off. The mode then refuses nothing until an owner re-enables it.